Developers building a production RAG system with Claude models on Google Cloud can study the relevant techniques in Claude Academy: chunking text, working with embeddings, running hybrid search with BM25, designing multi-index architectures, reranking, and applying contextual retrieval. An implementation guide covering all six sits in the course "Claude on Google Cloud", under the section title "Retrieval Augmented Generation".